**What breaks for customers when a Linked billing app gets deleted? I'm writing up the risks for my manager.**

Every customer is unlinked, and the deletion can't be undone. For a Linked billing app (Claude Platform OAuth, in beta), requests that bill a customer are refused, every OAuth token is revoked, and the client ID stops working. Anthropic doesn't email your customers about it, so tell them yourself before you delete. Offering Linked billing again means creating a new app, which starts in testing with a new client ID. Each customer has to link that new app, and the monthly spend caps they had set on the old one don't carry over.